**When session-scoped scheduled tasks can fire**

Session-scoped scheduled tasks, the prompts Claude runs on a schedule inside a Claude Code session, fire only while Claude Code is both running and idle. Closing the terminal stops them from firing, and so does letting the session exit. Backgrounding the session changes this for `/loop` tasks: they carry over to a background session, which keeps running without a terminal.